**Log check first, tool call later**

A tool call is the only proof that a Claude Enterprise MCP tunnel's domain and certificate are right, but an earlier check covers the connect token. Once the Docker Compose stack is up, search for two phrases:

```bash
docker compose logs tunnel-client | grep -E "relay authenticated|at capacity"
```

The phrase `at capacity` should be absent. Lines naming your routes should be present, and they signal that Anthropic accepted the token. Those are the `relay authenticated` lines from the `tunnel-client` service.